**A result that voids all later numbers**

Break counts for preserved thinking, the Claude API check matching `thinking` blocks to their history on models such as Claude Mythos 5.2, are worthless if the check never ran on the requests. The warning sign is a replay with intentionally edited history that comes back without a dropped block, and the right response is to stop before collecting data. The self-test in `drop_block_probe.py` (Python) flags this situation by exiting with code 1 and printing `NOT WIRED`.